**I have a long write-up and a pile of notes, and I need slides. How much of that can Claude take off my hands?**

Claude's file creation feature can get the PowerPoint presentation started for you. It can convert a document into slide format, organize research into a presentation, or turn notes into a deck. For your write-up, Claude would summarize the text and translate it to slides.

Plan on doing the last stretch yourself: you edit the deck directly to format it, polish it and add the finishing touches. Ask for PowerPoint by name, because if you don't name a file format, Claude may make the deck as an artifact, which you edit in Claude and export afterward.